**`setting_sources` / `settingSources` with `"project"` (Claude Agent SDK)**

`setting_sources` is a Python Agent SDK option, written `settingSources` in the TypeScript Agent SDK. Giving it the value `["project"]` loads CLAUDE.md, skills and hooks from the current directory. CLAUDE.md is where persistent rules belong, since its content is re-injected on every request. Hooks are callbacks that fire at specific points in the agent loop.

```python
from claude_agent_sdk import ClaudeAgentOptions

options = ClaudeAgentOptions(
    setting_sources=["project"],
)
```